**Q: Can someone show a full session-create call for Claude Managed Agents with two memory stores attached? I'm working in Python.**

Pass one `memory_store` entry per store in `resources`, up to eight per session. This Anthropic Python SDK example assumes you have already created `agent`, `environment`, a customer store named `store` and a shared store named `catalog`:

```python
session = client.beta.sessions.create(
    agent={"type": "agent", "id": agent.id, "version": agent.version},
    environment_id=environment.id,
    resources=[
        {
            "type": "memory_store",
            "memory_store_id": store.id,
            "access": "read_write",
            "instructions": "This customer's personal preferences.",
        },
        {
            "type": "memory_store",
            "memory_store_id": catalog.id,
            "access": "read_only",
            "instructions": "Brand-wide product guidance. Consult before recommending items.",
        },
    ],
)
```

Access is set separately on each entry. Memory stores are in the Claude Managed Agents public beta, and the SDK adds the `anthropic-beta` header automatically for `client.beta` methods.